**Q: If I pass the project and workspace in code but env vars are also set, which wins on Claude Models on Google Cloud (Anthropic managed)? What are the arguments called?**

The constructor wins. In the beta SDK clients for this Anthropic-operated platform, a Google Cloud project ID or Anthropic workspace ID given at construction overrides variables such as `ANTHROPIC_GOOGLE_CLOUD_PROJECT` and `ANTHROPIC_GOOGLE_CLOUD_WORKSPACE_ID`. Spelling varies by language:

| Language | Project | Workspace |
|---|---|---|
| Python, Ruby | `project` | `workspace_id` |
| TypeScript, PHP | `project` | `workspaceId` |
| Go | `Project` | `WorkspaceID` |

A Python example:

```python
from anthropic import AnthropicGoogleCloud

client = AnthropicGoogleCloud(project="my-project", workspace_id="wrkspc_...")
```

Watch the capitals in Go, where the name ends in `ID`.